Phoenix by HG Insights is a Claude marketplace plugin that lets users query detailed data about companies. Its listing names three things that can be queried. The first is what technologies companies use, the second is their spending patterns, and the third is their firmographic profiles, that is, descriptive information about each company as a business.